**Q: I'm a bit nervous about letting Claude Code run commands on my machine, but my teammate hates being interrupted by approval prompts. Can it suit both of us?**

Yes, through permission modes, which let each person choose how hands-on to be with Claude Code. For your style, Claude Code can ask you before it runs commands or makes changes. For your teammate's style, there is auto mode, in which a background safety check screens most actions instead of Claude Code asking about them. Note that the check covers most actions, not all of them. In either approach, the choice of mode belongs to the user, so you stay in control.